Two weeks after launching Claude Code, Marisol, an engineering enablement lead, notices that a tester's screenshots in `#claude-code` get more people trying the tool than her announcement did. She would like to keep that going. Anthropic's Claude Code communications kit, a collection of draft rollout messages, suggests recruiting champions after launch by sending a direct message to the two or three people most active in `#claude-code`.

The draft DM credits the person's posts, then invites them to make the role semi-official. It describes the job as low lift: mostly keep posting what they already post, with first crack at new features and a direct line to the Anthropic team. It also offers a short playbook if they accept. Marisol fills in [name] and [thread / screenshot], and rewrites the message in her own voice before sending.